**Q: Which Claude Code hook events can I attach an agent hook to? I'd like the full list of events with no type restrictions.**

Twelve events support all five Claude Code hook types, which are `command`, `http`, `mcp_tool`, `prompt` (an LLM evaluates whether to allow or block) and `agent` (an agentic verifier with tool access):

- `PermissionDenied`
- `PostToolBatch`
- `PostToolUse`
- `PostToolUseFailure`
- `PreToolUse`
- `Stop`
- `SubagentStop`
- `TaskCompleted`
- `TaskCreated`
- `TeammateIdle`
- `UserPromptExpansion`
- `UserPromptSubmit`

Watch for similar names that are missing from the list. `PermissionRequest` supports every type except `agent`, while `SubagentStart` and `StopFailure` support only `command`, `http` and `mcp_tool` hooks.